**My Claude Code command hook prints `permissionDecision: "allow"` and exits 1. I assumed the JSON wins, but since I set `"onFailure": "block"` the tool call gets blocked. Why?**

The exit code is the problem. The `onFailure` field (Claude Code v2.1.295 or later) controls what happens when a hook fails, and a command hook that exits with anything other than 0 or 2 has failed. Printing JSON that allows the action doesn't change that verdict. Have the script exit 0 whenever it returns a JSON decision.

A command hook also counts as failed when it can't start at all, for instance when the script or executable doesn't exist. With `"block"` set on a `PreToolUse` hook, either kind of failure stops the tool call.